JPMorganChase product teams were using Claude to turn requirements directly into engineering backlogs, Anthropic reported on November 9, 2026. Other teams at the firm used Claude Code for risk and controls assessments and for program planning. Anthropic introduced these examples by saying that the people closest to the business were building with Claude too.